A local repository that doesn't fit under 100 MB isn't rejected outright when Claude Code uploads it for a cloud session. Claude Code first narrows the upload to the current branch, next tries one squashed snapshot of the working tree, and fails only when even the snapshot is too large. Separately from size, the directory has to be a git repository holding at least one commit. Both requirements govern the bundle that `claude --cloud` creates.